During shutdown, a desktop music production assistant fires off one last API call to tell Claude that a stem export was abandoned. The developer wonders whether that extra call is needed.

It isn't. When an application has stopped work on a conversation, ending an async tool call on the Claude API takes no request. The app writes the `failed` result, which marks the call as ended, into its stored `messages`, and the result takes effect the next time that conversation is sent.

The case differs when the musician cancels one export and keeps chatting. The conversation continues, so the `failed` result goes in the next request. One exception applies: if Claude's last response has a server tool call or an MCP connector call with no result, the separate rules for requests with server tools govern what to send.